**A strict parser breaks when a new product appears**

Validation that accepts only a fixed list such as `cowork` and `claude_code`, or that fails on any extra JSON field, can stop a Claude Enterprise session export once a new product surface ships. Code reading Compliance API session objects should instead carry an unknown `product_surface` string onward unchanged and skip fields it was not written for. A handler built this way keeps running as coverage grows, and it is described as forward-compatible.